`pagingEachItem()`, chained onto `$client->beta->agents->versions->list($agent->id)`, lets a PHP `foreach` loop step through all versions of a Claude Managed Agents agent. Each item has a `version` number and an `updatedAt` value. The latter is a date-time object, so `->format(DateTimeInterface::ATOM)` converts it to a string. The call sits in the beta namespace of the Anthropic PHP SDK.

```php
foreach ($client->beta->agents->versions->list($agent->id)->pagingEachItem() as $version) {
    echo "Version {$version->version}: {$version->updatedAt->format(DateTimeInterface::ATOM)}\n";
}
```